**Select login method** is a Claude Code screen that a developer in an Enterprise Admin Console organization may see at sign-in. The right choice is **Your organization** when that option is listed. When it isn't listed, the developer picks **Claude account with subscription**. Either way, the developer then selects the organization in the browser again.